Claude Security runs hosted scans (beta) on an organization's connected repositories. The model calls in those scans aren't governed by Inference hooks, so a Claude Enterprise organization's AI security server doesn't receive them for an allow or deny verdict. Two related activities are governed: a session that a user opens to fix a finding, and the Claude Security plugin in Claude Code.